**Q: I'm designing a table for Access Transparency events. Which fields identify the event and whose content was viewed?**

Each `anthropic_access` activity on the Compliance API Activity Feed records a view by Anthropic personnel, and these fields identify it:

- `id` is a string that uniquely identifies the activity.
- `organization_id` is the owning organization in tagged format (`org_...`).
- `organization_uuid` is the same organization in UUID format.
- `workspace_id` is the workspace the content belongs to, as a string or null.
- `user_profile_id` is the user profile under which the accessed or preserved content was created, in tagged format (`uprof_...`).

Allow empty values in the last two columns. `workspace_id` can be null, and `user_profile_id` appears only when the content was created under a user profile.